Sota Kariuki is auditing his sales team's software list. The reps run their outbound prospecting through Apollo, and a second team uses Salesloft. Reading the connector table for Anthropic's sales plugin, he noticed Apollo in two rows and wanted to be sure which tools belong where.

For sales engagement, placeholder `~~sales engagement`, the plugin includes two servers, Outreach and Apollo, and names Salesloft as another option. Apollo is also one of the included servers for data enrichment (`~~data enrichment`), next to Clay, ZoomInfo, Lusha and Crunchbase, so it is listed under both categories.

For Sota, the Apollo team uses an included server. The Salesloft team can connect its own, since the plugin's skills refer to a category and any MCP server in that category works.